**Three faults that masquerade as a measurement**

A mismatched field name, a silently failed lookup, and a default that papers over an exception can each put a blank or a zero into the output of an eval for a Claude application. The symptoms are a `cost_usd` reading `$0.00`, a `latency_s` reading `0.0`, or a `usage` with nothing in it. Results like these hardly ever describe what the app really did. The correct diagnosis is a runner bug, to be fixed in the script that runs the cases instead of being reported.